One Python script, written through code execution, is meant to do all the work of the StockPilot inventory report: read the CSVs a single time, calculate every figure and output markdown. Making a separate tool call for each SKU (product identifier) is ruled out. These instructions to Claude come from the skill named weekly-report, part of the Code with Claude 2026 Workshop W5 materials in Anthropic's anthropics/cwc-workshops repository.